**I keep seeing `/ship` mentioned for Claude Code. Is it just a shortcut for creating a GitHub PR?**

It does more than that, and it isn't limited to GitHub. `/ship` is a Claude Code command that opens a pull request or merge request on GitHub, GitLab, Bitbucket, or Azure DevOps. Claude also reviews your change, and once the pull request exists it continues working on it from your session. That continuing work has a name: a watch. So a single `/ship` covers three things: the review of your change, the opening of the pull request or merge request, and the follow-up afterward.